**Our bucket says Draining. Does that mean writes have stopped?**

*I detached the last workspace and the Claude Console shows Draining. I planned to wait for the status to clear and call it done.*

Don't wait on it. With Enterprise Frontier Safeguards (EFS, in beta), the External Storage, Anthropic's record of your customer-owned bucket, turns `draining` (**Draining** in the Console) after the final detach. The status can appear early, and it has no end date.

Check the Google Cloud bucket directly. Send test requests with no sensitive data from each workspace, then list `slab/`, where Sealed Safety Data arrives, using your own bucket name and organization ID:

```bash
gcloud storage ls gs://acme-claude-retention/8a3f2c1e-5b7d-4e9a-a1c6-2f4e8d0b7c35/safeguards-data/slab/ --recursive --long
```

Repeat the listing until new objects stop appearing.